An engineering manager at a logistics company has heard that some teams build agents that get better from their colleagues' corrections, and she wants a technical explanation that she can watch between meetings instead of attending a live event. The webinar "How Warp builds self improving agents on Claude" fits that need. It is available on demand on claude.com, at https://claude.com/resources/webinars/how-warp-builds-self-improving-agents-on-claude.

In it, Zach Lloyd, founder and CEO of Warp, joins Anthropic's Applied AI team for a technical look at self-improvement loops, in which human feedback on an agent's work is turned into updates to the agent's skills. The featured speakers are Lloyd, Carly Ryan of Applied AI at Anthropic, and Tina Karraz, a Growth AE at Anthropic.